**Q: If I approve a spend limit increase request through the Claude API, does it just flip a status flag? I assume I then have to set the new limit in a second call.**

No second call is needed. The beta Approve Spend Limit Increase Request endpoint (`POST /v1/organizations/spend_limit_increase_requests/{spend_limit_increase_request_id}/approve`) does two things. It writes a per-user spend limit at the `amount` you send, for the member who submitted the request, and it transitions the request to `approved`.

For example, approving with `{"amount": "50000", "period": "monthly"}` in a USD organization gives the requester a per-user monthly limit of $500.00, because `amount` is in minor units (cents). The limit written is per-user, so it applies to the requester.